An intern on a funeral-flower delivery site has been handed a Google Cloud project name and told to get Claude writing card-message suggestions. One blank remains in the environment file, and she has no login for Anthropic's web console.

The blank is the workspace ID for Claude Models on Google Cloud (Anthropic managed), the Claude API that Anthropic operates through a Google Cloud project. It is displayed in the Claude Console under Settings > Workspaces. Since she can't open the Console, she has to ask a colleague who can. A quick check on what she receives is the prefix, because workspace IDs start with `wrkspc_`.

```bash
export ANTHROPIC_GOOGLE_CLOUD_WORKSPACE_ID="wrkspc_..."
```

The platform's SDK clients, which are in beta, read this variable. It is required unless a base URL is set with `ANTHROPIC_GOOGLE_CLOUD_BASE_URL`, and a client with neither raises an error.